When a developer on Claude Platform leaves room for uncertainty in an answer, anchors responses in direct quotes, and has claims verified with citations, the three practices serve one goal. Each works against output that is wrong or lacks support. Such output is called a hallucination, and these practices are ways to minimize hallucinations in what Claude produces.